**Platform requirement for Claude Desktop SSH sessions**

The platform requirement for an SSH session, which runs Claude Code on a remote machine from Claude Desktop, accepts three operating systems: Linux, macOS, and Windows. The processor architecture must be x86_64 or arm64, and the machine has to meet the system requirements. Some things work differently when the remote machine runs Windows, so check those differences in that case. You also need to be able to log in to the machine with `ssh` from a terminal on your computer.